`page.data`, `page.next_page?` and `page.next_page` give direct access to a paginated Claude API list response in the Anthropic Ruby SDK. `data` contains the items on the current page, `next_page?` reports whether another page exists, and `next_page` returns that page. The last two are the more granular alternative to `auto_paging_each`, the iterator that fetches pages automatically.

```ruby
anthropic = Anthropic::Client.new
page = anthropic.messages.batches.list(limit: 20)

batch = page.data[0]
puts(batch.id)

page = page.next_page if page.next_page?
```